**Preflight checklist: a host image for a TypeScript sandbox worker**

Before shipping the image that will execute tools for a self-hosted Claude Managed Agents environment (`config.type: "self_hosted"`, where Anthropic runs the agent loop and your infrastructure runs the tools), check these items.

1. **Shell.** The SDK helpers need `/bin/bash` at exactly that path. A bash installed elsewhere and reachable through `PATH` does not count.
2. **Node and archive tools.** The TypeScript SDK also needs Node.js 22+, plus `unzip` and `tar` on `PATH`. Python and Go workers extract archives with their standard libraries.
3. **Memory stores.** If sessions attach them, the host must be POSIX (Linux or macOS) with a writable `/mnt/memory`. Windows is excluded because the worker opens memory files with `O_NOFOLLOW`.
4. **Skills.** The agent's skills land in `{workdir}/skills/<name>/` before any tool call, so with the code below they appear under `/workspace/skills/`. The SDK and the `ant` CLI mark those files executable. A homegrown skills downloader must set permissions itself.
5. **Entrypoint.** `EnvironmentWorker` is the helper that polls for work and executes tools. Supply both environment variables and wire the two signals to an `AbortController`:

```typescript
import Anthropic from "@anthropic-ai/sdk";
import { EnvironmentWorker } from "@anthropic-ai/sdk/helpers/beta/environments";

const environmentKey = process.env.ANTHROPIC_ENVIRONMENT_KEY!;
const environmentId = process.env.ANTHROPIC_ENVIRONMENT_ID!;
const client = new Anthropic({ authToken: environmentKey });
const ctrl = new AbortController();
process.once("SIGTERM", () => ctrl.abort());
process.once("SIGINT", () => ctrl.abort());

await new EnvironmentWorker({
  client,
  environmentId,
  environmentKey,
  workdir: "/workspace",
  signal: ctrl.signal
}).run();
```

The environment key goes in twice: once as the client's `authToken` and once as the worker's `environmentKey`.